An Anthropic environment's configuration is one of two kinds, Anthropic Cloud or self-hosted, and Terraform represents the two as sibling blocks. Anthropic Cloud settings appear under `config.cloud`. The self-hosted type appears as `config.self_hosted`, whose nested schema is empty, with no attributes listed. Both sit inside `config`, a read-only attribute of the `anthropic_beta_environment` data source in Anthropic's Terraform provider (`anthropics/anthropic`, public beta).